Stopping the old containers comes last when you want a Claude Enterprise MCP tunnel to keep serving through an edit on a single Docker Compose host. Before that, you make the edit, bring up a proxy in a second Compose project, bring up that project's tunnel client, and test the new project. Do not spread this work over several terminals or directories: all of it belongs in one shell session inside the directory where the install was deployed. This sequence of edit, new proxy, new tunnel client, test, and shutdown of the first project is the no-gap Docker Compose change.